**Why GitHub calls can go direct from Claude Desktop on 3P**

A proxy answer that lists nothing but SOCKS proxies makes the server behind the built-in GitHub connector connect with no proxy. Claude Desktop on 3P obtains that answer as it starts the server, for example at launch or following a sign-in. It resolves for the GitHub API host, which is `api.github.com`, a GitHub Enterprise Server instance's own host, or `api.<tenant>.ghe.com` for a `ghe.com` tenant. The answer is the app proxy, taken from `egressProxyUrl` or `egressProxyPacUrl` when pinned and from the OS settings when not.